Sessions in Claude Managed Agents hold state, and removing a transcript is up to you, because it persists until deleted. That applies to a session in which the agent keeps responding while tool calls run. The beta feature behind that behavior, async tools, is not eligible for zero data retention (ZDR), with an exception only for self-hosted Managed Agents under Legacy ZDR.